Fetching patent and IP-legal material in Claude is handled by nine tools that start with "get" and one that starts with "lookup." The nine are `getPatentDetails`, `getPriorArt`, `getPriorArtDocument`, `getFileHistory`, `getFileHistoryDocument`, `getPtabDecision`, `getGermanCaseLaw`, `getDocumentMetadata` and `getChunk`; the other is `lookupDocumentsByNumber`. Together they make up the retrieval and lookup tools of the DeepIP connector listed in the Claude marketplace.